**Q: Same instruction, two possible homes: the `system` field or a system-role message appended to the chat. Why would the prompt cache care which one I pick?**

Prompt caching in the Claude API matches on a prefix, and a request renders in the order `tools`, `system`, `messages`. A change at any position invalidates everything after it. The top-level `system` field sits ahead of the whole conversation history, so editing it forces every previously cached turn to be processed again uncached. A `{"role": "system", "content": "..."}` entry appended to `messages[]` lands after the history, so the cached prefix still matches. The appended form depends on model and platform support: Claude Opus 5.5 and Claude Haiku 5.5 accept it, for example, while Claude Sonnet 5 does not.